Two colleagues with identical setups compare screens and find that one shows a far larger figure for the space their saved procedures occupy. They suspect that one installation is broken.

Both are looking at the Skills row of `/context` in Claude Code. That row concerns the skill listing, the skill names and descriptions loaded into context under a character budget. From v2.1.196, the row reports the size of the listing after the budget is applied, so it matches what the model receives. Before v2.1.196, the row counted the full text of every description and could show a value several times larger than the configured budget.

They compare Claude Code versions and find that the larger number comes from a release older than v2.1.196, where the row counted full description text.